**Briefing: the `prepare_adata()` helper in the scvi-tools skill**

**What it is.** The scvi-tools skill belongs to Anthropic's Bio-Research plugin, published in the GitHub repository anthropics/knowledge-work-plugins. It provides a complete preparation function, `prepare_adata()`, in `scripts/model_utils.py`.

**What it handles.** The function performs mitochondrial quality control (QC) filtering, filters cells and genes, stores counts in a layer, selects highly variable genes (HVGs), and subsets the AnnData object to them. HVG selection is batch-aware if `batch_key` is provided.

```python
from model_utils import prepare_adata

adata = prepare_adata(
    adata,
    batch_key="batch",
    n_top_genes=2000,
    min_genes=200,
    max_mito_pct=20
)

import scvi
scvi.model.SCVI.setup_anndata(adata, layer="counts", batch_key="batch")
```

**What it leaves to you.** The skill's data preparation reference lists three key requirements for scvi-tools: raw counts rather than normalized values, highly variable gene selection, and a proper `setup_anndata()` call. The helper stores the counts and selects the genes. Registration is a separate call made afterwards for the chosen model, as the final line of the code shows.

**How its example settings relate to manual filtering.** The values `min_genes=200` and `max_mito_pct=20` echo the thresholds in the reference's step-by-step version. There, with scanpy imported as `sc`, cells pass through `sc.pp.filter_cells(adata, min_genes=200)` and `sc.pp.filter_cells(adata, max_genes=5000)`, cells are kept when `pct_counts_mt` (the mitochondrial percentage) is below 20, and genes pass through `sc.pp.filter_genes(adata, min_cells=3)`.